**Why a shell command is refused over where it runs**

A command can be refused in a worktree-isolated Claude Code session purely because of the directory it would run in. If that directory turns out to be the main checkout, Claude Code stops the command, and it does the same when it has no way to confirm the directory remains outside the main checkout. Bash, PowerShell and Monitor commands are all subject to this rule, known as the command working-directory check. For PowerShell it is the sole isolation check that Claude Code performs.